To look up a card, check a card transaction or edit a transaction that is still a draft, a user of the Light finance platform can ask Claude, provided the Light connector from the Claude marketplace is connected. The editing that the listing describes applies to draft transactions. Card tools named on the listing are `attach_card_transaction_receipt`, `modify_draft_card_transactions`, `get_card_transaction_details` and `get_card_details`.